**Everyone puts the current date in the system prompt. It's harmless, isn't it? I'm building a scheduling assistant with conversations that last days.**

On Claude models with preserved thinking, such as Claude Sonnet 5.6, it's a pitfall. Each thinking block you send back gets a prefix check against what preceded it: `system`, `tools`, and earlier messages. If `system` contains today's date, it changes at midnight. That alters the prefix of the thinking already in the conversation, the thinking becomes invalid, and the next request can fail.

Make the assistant append-only. Keep the system prompt exactly as it was when the conversation began, and state the new date in a message at the end. Leave that message in place on later requests.